How much an agent leans on its own notes versus re-fetching cleared content is adjustable, and the right setting varies by workload. Three questions guide it: how big the tool results are, how frequently the agent returns to them, and how cheap a repeat call is. The answers inform the `trigger` threshold and the `keep` count of `clear_tool_uses_20250919`, the Claude API's tool-result clearing edit (beta `context-management-2025-06-27`). Trying a few combinations against the real agent is the recommended way to choose.